Signature verification on a Zoom webhook relies on a string stored in the subscription's `secret_token` field. It sits beside two other fields: `events`, which lists event types as strings in an array, and `notification_endpoint_url`, which holds the HTTPS URL as a string. Together these three make up the subscription object schema given by the partner-built Zoom plugin's webhooks reference in Anthropic's knowledge-work-plugins GitHub repository.